**Q: I remember that a session at `requires_action` only wanted tool results or confirmations. Will a user message bounce there?**

In a Claude Managed Agents (beta) session with async tools, the API accepts a `user.message` event at `requires_action`. You can also send one while scripts and tool calls are open, without waiting for the session to go idle. The API still rejects a message in a few cases, so keep handling rejections. Acceptance says nothing about timing. The agent can read the message and respond before its scripts end, or it can read the message later, and its reply might not come until a script gives output.